"A few hours of a lawyer's time at the right moment is usually cheaper than the mistake," non-lawyer users of the commercial-legal plugin in anthropics/claude-for-legal are told during setup. The claim accompanies a distinction between two things: research, organization and structure, where the plugin says it is strong, and licensed legal judgment on a specific situation, which it says no tool can supply. That distinction is the stated basis for the non-lawyer mode described in the plugin's cold-start-interview skill.